**Test plan for an organization webhook receiver**

The cases below exercise a receiver for organization webhooks, a beta feature of the Claude API in which Anthropic sends events about your organization to a URL you register. Deliveries follow the Standard Webhooks specification, so each simulated request needs the three headers that a real one has: `webhook-id`, `webhook-timestamp`, and `webhook-signature`.

| # | Input | Expected behavior |
| --- | --- | --- |
| 1 | An event signed with the endpoint's signing secret | A Standard Webhooks library verifies the signature, and the receiver returns `2xx` |
| 2 | An event whose signature doesn't verify | The receiver doesn't trust the event or act on it |
| 3 | The same event `id` sent twice | The follow-up work runs once |
| 4 | An event whose processing takes 20 seconds | The `2xx` goes out within 5 seconds, and the processing happens afterward |
| 5 | An older event signed with a newly issued secret | Verification passes once the receiver holds the new secret |

Case 3 exists because Anthropic might deliver one event several times. All copies share an `id`, and the `webhook-id` header holds that same value.

Case 4 protects against lost events. An attempt fails when the status isn't `2xx` or when no answer comes within 5 seconds. Anthropic tries again a few times over the next few minutes and then drops the event, which means that even a brief outage can cost you events.

Case 5 imitates `POST /v1/organizations/webhooks/{webhook_endpoint_id}/regenerate_signing_secret`. That request ends the old secret immediately, and every later delivery, including a retry of an earlier event, is signed with the replacement. Measure how quickly the receiver can load a new secret, since it needs the value right away.